**Telling results apart from inputs in a session's file list**

*I mount three reference files into a Claude Managed Agents session, and the agent writes one. Do I have to match filenames to download only the new one?*

No filename matching is needed. A Files API listing scoped to a session holds both the agent's outputs and the input files you mounted, and each entry's `downloadable` field separates them. Skip the entries where it is false before you call `client.beta.files.download(f.id)`. In TypeScript:

```ts
for await (const f of client.beta.files.list({
  scope_id: session.id,
  betas: ["managed-agents-2026-04-01"],
})) {
  if (!f.downloadable) continue; // skips the mounted inputs
  const resp = await client.beta.files.download(f.id);
}
```

The `betas` value is required whenever you filter by `scope_id`, and that parameter needs `@anthropic-ai/sdk` 0.88.0 or later.